`--debug` serves as the debugging tool of `ant`, the CLI for the Claude API. It is a global flag, meaning it is not tied to a single resource and can be added to any command. The CLI then writes the exact HTTP request it made and the HTTP response it got to stderr, the standard error stream. API keys are redacted in that output.

```bash
ant --debug models list
```

Here the flag traces the call that lists models.